Priyanka is writing an onboarding handout for new administrators at a chain of language schools. Her draft says "click Library," but a reviewer whose own organization also uses Claude says no such word appears on her screen, and Priyanka wonders whether she has miscounted or mislabeled the headings.

Both of them can be right. On Claude Team and Enterprise plans, the new Organization settings menu sorts its pages into five sections: Organization, Spend, People, Products, and Library. The last of these carries a different name in some organizations, where it reads Plugins or Libraries. Priyanka should list all five sections in her handout and add a note beside Library giving the two alternative names, or open her own Organization settings and use the label shown there. The five-section grouping applies to the new menu, recognizable by a search box at the top of the page.